A change-approval form at a dental-supply wholesaler asks which cloud resources each step of a script will create. The step in question tells Anthropic about the Google Cloud Storage bucket where the company wants its Claude workspace's safety data kept.

The correct entry is "none". In Enterprise Frontier Safeguards (beta), customer-owned storage keeps a workspace's Sealed Safety Data in a bucket in your own cloud account. Registering that bucket through the Admin API creates an External Storage, which is only Anthropic's record of the bucket. Nothing appears in Google Cloud. The record exists so that the Claude Console can fill in your Terraform commands, and the Terraform file creates the real bucket later.

A reviewer who checks the Claude Console will see different wording: there, the same record is called a storage destination.